**Q: Our Slack is enormous and our inboxes are worse. When the internal-comms skill has Claude draft a company newsletter, what is it actually told to look for in all of that?**

The company newsletter guide in Anthropic's internal-comms skill (anthropics/skills repository) gives a filter for each, assuming Claude has access. In Slack, Claude is told to look for messages in channels with lots of people, where the message has lots of reactions or lots of responses within the thread. In email, it is told to look for things from executives that discuss company-wide announcements. The Slack filter therefore rests on audience size and engagement, while the email filter rests on the sender and the subject matter.